Samir, an accountant on a hybrid finance team, is taking a week off, and the dates may still shift. His team runs its daily check-ins through Geekbot, an assistant for Slack and Microsoft Teams. He wants to record the absence from Claude and be able to change or remove it later.

The Geekbot integration for Claude has four tools for out-of-office entries, named in its Claude marketplace listing: `create_out_of_office`, `list_out_of_office`, `edit_out_of_office` and `delete_out_of_office`. The names line up with Samir's needs, from adding the entry to viewing, adjusting or removing it if the trip is cancelled.

Two further tools concern people: `get_current_user` and `list_team_members`. To use any of these, Samir connects Geekbot through "Add to Claude" at claude.com/marketplace/plugins/geekbot, and the feature requires a Geekbot paid plan.